**Q: If I only want to blank out a Claude Tag Bundle's description, I can send just that field and the name and instructions stay put, right?**

Yes. A Bundle is the Claude Tag object that holds instructions and grants and can be attached to Slack channels or workspaces. Update Bundle in Anthropic's beta Organization API changes its name, description, or instructions as a partial update, so any field you leave out is unchanged. To clear `description` or `instructions`, send null or an empty string:

```
POST /v1/organizations/claude_tag/bundles/{bundle_id}

{"description": null}
```

Sending `""` in place of null clears the description as well. Some Bundles are managed in claude.ai, and an update of one of those returns 400.